If an API response delivers its headers and then its body goes quiet, Claude Code aborts the request, by default after 300000 milliseconds. This protection is active out of the box with every provider. You can lengthen the wait but not shorten it, since `300000` is also the floor. The feature is the stream watchdog: `CLAUDE_STREAM_IDLE_TIMEOUT_MS` holds its timeout, and `CLAUDE_ENABLE_STREAM_WATCHDOG=0` switches it off. Here the Python Agent SDK raises the timeout:

```python
from claude_agent_sdk import ClaudeAgentOptions

options = ClaudeAgentOptions(
    env={"CLAUDE_STREAM_IDLE_TIMEOUT_MS": "600000"},
)
```